When a user asks about their tasks, wants to add or complete one, or needs help keeping track of commitments, Anthropic's productivity plugin has a skill whose description says to reference it for exactly those cases. That skill is named `task-management`, and it works through a shared `TASKS.md` file. Its frontmatter includes this setting:

```
user-invocable: false
```

The plugin lives in the GitHub repository anthropics/knowledge-work-plugins.